**Allowed API hosts** is the setting to rely on when **Allowed API paths** can't express what Claude needs from a Claude Tag authorization server connection. This happens when the path contains something that can't be listed, or when it is in the token endpoint's folder. Put the API on a different host, then connect the server again with **Allowed API hosts** that don't cover the token endpoint's host. The other option is to have Claude use another path.